To work out whether model replies stream in self-hosted Claude Managed Agents, ask two questions. Does the server use the `gateway` provider, and is that provider's streaming off? Only when both answers are yes do replies arrive without streaming. With any other provider they stream, so disabling streaming means using `gateway`. The setting to inspect is `inference.gateway.streaming`.